The debug log of a garden-planning app used to show what Claude sent back. Since the upgrade to 1.x of the `anthropic` Python SDK, the same line logs a method object instead of the body. The developer is puzzled, because the app is fully synchronous and he assumed that only async code was affected.

This break reaches sync clients as well. On a result of `.with_raw_response`, the accessor that exposes the HTTP response, the `.text` and `.content` properties have been replaced by methods. The second one also changes its name: `.content` becomes `.read()`.

```python
# 0.x
body, data = r.text, r.content

# 1.x, sync client (APIResponse)
body, data = r.text(), r.read()

# 1.x, async client (AsyncAPIResponse)
body, data = await r.text(), await r.read()
```

His sync app needs the middle form. An async client additionally awaits both calls.